Leila's board has seen other startups release faster with AI and wants the same from her engineering group. She needs to explain why she is asking for time on tests and documentation first.

Artemis Security's experience supports her case. Co-founder Dan Shiebler said in Anthropic's "The Claude Code guide for startups" (August 20, 2026) that the company's increased deployment speed only works "because we've invested deeply in testing infrastructure, codebase organization, and team knowledge systems that let agents ship end to end."

Those three investments are the condition for the speed, in his account, because they let agents carry work all the way through. Shiebler described the result this way: "This is the flywheel we've built with Claude: structure your codebase, knowledge base, and team the right way, and every contribution compounds." The guide places his remarks under its third rule, "Trust, but verify."